**Finding the manager in Zoom's Android Contact Center SDK**

Someone building a native Android integration with Zoom Contact Center may want to know which name in the SDK acts as its manager. According to the partner-built Zoom plugin's `contact-center/android` skill in anthropics/knowledge-work-plugins, the Zoom Contact Center SDK for Android has one identifier listed under "SDK manager":

```
ZoomCCInterface
```

The skill also reflects this name in one of its trigger phrases, "zoomccinterface android".